**I pictured `axt-verify run` reading events first and looking at signatures afterwards. Is that the order?**

It is the reverse. For the Access Transparency transparency log (in beta), a run starts with the checkpoint, the signed statement that commits to the log's entries:

1. Fetch the latest checkpoint and verify its signature and origin line.
2. Prove that the log is an append-only extension of the checkpoint the previous run saved.
3. Page through Access Transparency events on the Activity Feed.
4. Rebuild each event's leaves (its candidate log entries) and verify an inclusion proof against them.
5. Compare any event verified earlier with what was recorded then.
6. Save the new checkpoint and progress to the `--state` file, where the next run begins.